The failure emails of a climbing gym's back-office tool translate error codes into friendly sentences. One morning the route-rotation agent job fails and the email body is blank, because the code was not in the lookup table.

The job is a scheduled deployment in Claude Managed Agents (beta header `managed-agents-2026-04-01`, set by the SDK). A failed trigger writes a deployment run whose `error.type` explains why session creation was rejected. Beyond `session_rate_limited_error` and the resource errors (`environment_archived_error`, `agent_archived_error`, `vault_not_found_error`, `vault_archived_error`), that field can be `unknown_error`. The table needs that entry, plus a fallback for other types such as `session_creation_rejected_error`. In Python:

```python
labels = {
    "session_rate_limited_error": "Rate-limited",
    "unknown_error": "Unknown failure",
}
for run in client.beta.deployment_runs.list(deployment_id=deployment.id, has_error=True):
    print(labels.get(run.error.type, run.error.type), run.error.message)
```

Printing `error.message` beside the label keeps the email from being empty whatever the type.